Suppose a Model Context Protocol client reads one protocol version from a server's published MCP Server Card (a static metadata document fetched before connecting) and then receives a different one over the live connection. Identity, endpoint and protocol-version data appear in both places and SHOULD be kept aligned, yet mismatches can occur. Under SEP-2127 (created 2026-01-21), the values the client SHOULD prefer are those returned live by the `server/discover` RPC.